**Q: I thought Claude Code always updates itself, but my Homebrew copy is old. What happened?**

Automatic background updates are the default for native installations. Claude Code installed through Homebrew, WinGet, apt, dnf, or apk does not auto-update by default, so you upgrade it manually.

For Homebrew, run the command that matches the cask (the Homebrew package) you installed, either `claude-code` or `claude-code@latest`:

```bash
brew upgrade claude-code
```

```bash
brew upgrade claude-code@latest
```

For WinGet, the command is:

```powershell
winget upgrade Anthropic.ClaudeCode
```

Installations from apt, dnf, or apk are upgraded manually through that Linux package manager.